**How to download Message Batch results from the Claude API with curl**

This procedure fetches the output of a Message Batch, a group of requests handled by the Message Batches API, directly from `api.anthropic.com`.

1. Put the batch's ID in the shell variable `MESSAGE_BATCH_ID` and your API key in `ANTHROPIC_API_KEY`.

2. Run the request:

```bash
curl https://api.anthropic.com/v1/messages/batches/$MESSAGE_BATCH_ID/results \
    -H 'anthropic-version: 2026-10-21' \
    -H "Authorization: Bearer $ANTHROPIC_API_KEY"
```

3. Check the two headers. The key travels as a bearer token, so the `Authorization` value is the word `Bearer`, a space and the key. That header uses double quotes so that the shell expands the variable. The other header, `anthropic-version: 2026-10-21`, has no variable in it and can sit in single quotes. The same version value is used in the equivalent commands for Claude Platform on AWS and for Google Cloud (Anthropic managed).

4. Read the output as a `.jsonl` stream, in which every line is a JSON object with the result of one request. Lines are not guaranteed to arrive in request order, so match them to your requests by `custom_id`.

5. Handle a failed call. Like every Claude API method, this one can return the general HTTP errors. It also has its own listed codes. For example, a response with HTTP status 400 can carry `claude_code_key_creator_not_member` in the body field `error.details.error_code`.